**Reconciling 48,000 "units" with no Anthropic invoice to match them against**

*Closing the month for Claude Models on Google Cloud (Anthropic managed). I've been waiting for paperwork from Anthropic so I can tie out the numbers. Did it get lost?*

Nothing got lost, because Anthropic sends no separate invoice for this offering. Billing runs through Google Cloud Marketplace, so your Google Cloud bill is the document to reconcile against.

Anthropic does the metering and reports your usage to Google Cloud in Claude Consumption Units. Each unit is worth $0.01 USD, which makes 48,000 units $480. To look at the usage behind the charges, open the **Usage** and **Cost** pages in the Claude Console.